# Questions and answers on operating an Enterprise Managed Auth connector

Enterprise Managed Auth (EMA), on Claude Team and Enterprise plans, signs an organization's users in to an MCP connector by exchanging an identity assertion, a signed JWT, for an access token. The assertion comes from the customer's identity provider or from Claude ("Claude-issued").

**Can we tidy up our `issuer` URL by dropping a trailing slash?**
No. Once customers are set up, any change to the `issuer` in your authorization server metadata stops their Claude-issued sign-ins, and a trailing slash counts as a change.

**We are evaluating a hosted identity platform. What must it do?**
It needs to support the JWT bearer grant defined in RFC 7523, perform all of the identity assertion validation checks, and trust an issuer URL that doesn't belong to the customer's identity provider.

**Why does Claude send a client ID ending in `confidential_client`?**
Your server uses Claude's Client ID Metadata Document and lists `private_key_jwt` in `token_endpoint_auth_methods_supported`. In that combination, Claude identifies itself as `https://claude.ai/oauth/mcp-oauth-client-metadata/confidential_client`. Accept that value in addition to the public document's URL, and check the signed client assertion against the keys at the `jwks_uri` in the `confidential_client` document.

**A customer removed someone from their Claude organization. Why does that person's token still work?**
Removal stops Claude from signing further Claude-issued assertions for the user, but it leaves tokens you already issued valid. Access lasts no longer than the token's lifetime. Since Claude obtains replacements for current users without any interaction, a lifetime such as one hour works and keeps that window short.